**Q: Say I open the historicals workbook from initiating-coverage and want to know about one-offs, or which filing the data came from. Where would I look?**

Look at the "Notes" sheet, the fifth sheet of the historical financials file that Task 2 of the initiating-coverage skill creates for a public company. The skill, from the equity-research plugin in Anthropic's anthropics/financial-services repository, tells Claude to document five things there. These are the 10-K filing date and fiscal year end, any one-time items or adjustments, differences between non-GAAP and GAAP figures, the segment breakdown if revenue is split by product or geography, and notes on data quality and limitations.